The pre-flight checklist in anthropics/claude-code-playground, `_template/PREFLIGHT.md`, opens with a rule about models. Each entry contributed to the GitHub repository must have been built on, or re-run on, publicly available models only. The rule covers what an entry says as well as what it runs: unreleased models and unreleased features may be neither used nor mentioned in it.